**Q: I always assumed that if one of my customers got in trouble using Claude through my product, only that customer would be affected. Is that right?**

Not by default. Requests that you send to the Claude API for your customers (Anthropic calls them end customers) arrive under your organization. Without user profiles, one end customer's usage can lead to a restriction or a ban on your whole organization.

User profiles address this risk. A user profile is something you create for each end customer, and its ID goes on each request you make for them. Anthropic can then apply a restriction or a ban to that one user profile instead of to the entire organization.